# Global entry points for MCP Apps in Claude

An MCP App is a user interface that a connector supplies and Claude renders. Ordinarily, a person opens one by asking Claude for it in a conversation. A **global entry point** adds a second way in. It is a mark that the developer places on one of the connector's tools, and it lets Claude list the app on the **Artifacts** page at claude.ai/artifacts. From that page, people launch the app with no request to Claude, and they can pin it to the sidebar. The feature is meant for developers of a remote connector whose MCP App already renders in Claude.

## Who can use them

Three limits apply together:

* The organization must have access to entry points.
* The connector must be a Verified directory connector or a custom connector. A connector installed from a Community listing can't have entry points.
* The user needs the unified Claude experience, which combines chat and Cowork.

When any one of these is missing, the app opens the ordinary way: the person asks Claude for it in a conversation.

## What opens

Each rendered instance of the app's UI in Claude is called a **view**. A view launched from an entry point begins without context, because the user has made no request and no conversation exists yet. On the web, every launch from an entry point opens the app in a new conversation, so opening it twice produces two conversations.

Developers can also declare an icon. Claude can show that icon in two places: on the app's tile on the Artifacts page, and over the view once it is open.